**Do I need a second crate for admin calls in Rust?**

Q: I'm planning a Rust provisioning tool that registers our Google Cloud Storage bucket with Anthropic. I assumed the admin endpoints ship as a separate package. Which one do I install?

A: You use the same `anthropic` crate, with its `admin` feature switched on. That feature enables the Rust SDK's Admin API methods, which your program needs before it can script customer-owned storage for Enterprise Frontier Safeguards (EFS, in beta):

```bash
cargo add anthropic --features admin
```

Customer-owned storage keeps a workspace's Sealed Safety Data in a bucket in your own cloud account. To authenticate the tool, set `ANTHROPIC_AUTH_TOKEN` to an access token with the `org:admin` scope, from an account that has the admin role, and unset `ANTHROPIC_API_KEY`.